# Schema mapping note: loading organization data into warehouse tables

A nightly loader flattens responses from the Claude Admin API and the Claude Enterprise endpoints into tables. The column names can stay, but the JSON path behind each one differs on API version `2026-10-21`. The old paths are absent on that version.

| Table and column | Previous path | Path on `2026-10-21` | Operations affected |
| --- | --- | --- | --- |
| `rate_limits.kind` | `group_type` | `group.type` | List organization limits, list workspace limits, set a workspace's limits |
| `groups.roles` | `roles` | `role_ids` | RBAC group create, list, retrieve, update |
| `members.group` | `group_id` | `rbac_group_id` | RBAC group member list, add, remove |
| `roles.label` | `name` | `display_name` | RBAC role list, retrieve |
| `usage.email`, `cost.email` | `actor.email` | `actor.email_address` | Claude Enterprise Analytics per-user usage and cost reports |
| `activity` rows | `summaries` | `data` | Claude Enterprise Analytics activity summaries |

RBAC stands for role-based access control, the groups and roles of a Claude Enterprise organization.

Two entries need more than a rename in the mapping file. `group.type` is nested, so the extractor must descend into the `group` object. For activity summaries, the changed field is the one that holds the summaries, so a loader still reading `summaries` finds no rows to insert.

The `api_keys` table gains a boolean column, `all_workspaces`. On `2026-10-21` it is true when the key has `scope: {"type": "organization"}`. Such a scope has no `workspace_id` inside it, so the workspace column must be nullable and the extractor must tolerate the missing member.